Devon, a 1L, wants five Contracts essay prompts before Friday's midterm and isn't sure how to tell the tool both the subject and the format in one line.

In the law-student plugin from Anthropic's claude-for-legal repository, the `session` skill is invoked as `/law-student:session` and takes these arguments:

```
<subject> <n> [--mbe | --essay | --flashcards]
```

The subject comes first, then the number of questions, then an optional flag for the method. Devon's request becomes:

```
/law-student:session Contracts 5 --essay
```

A shorter form such as `Evidence 10` also works, since the flag is optional. If Devon leaves out the subject or the number, the skill tells Claude to ask: "What subject, and how many questions? (e.g., `Evidence 10` or `Contracts 5 --essay`.)"